**Q: For redundancy I planned to have two servers each hold a Zoom WebSocket on the same subscription. Both will stay connected side by side, won't they?**

They won't. According to the WebSocket connection guide in the Zoom plugin from Anthropic's knowledge-work-plugins repository, Zoom allows 1 connection per subscription, and opening a new connection closes the existing one. The subscription here is the WebSocket subscription whose ID, from Marketplace, goes in the `subscriptionId` parameter of the connection URL. If the second server connects with the same `subscriptionId`, the first server's connection is closed, so only the newer socket remains open on that subscription.